Project and project tag reports belong to the Usage and Cost Analytics API and are in beta under the header `analytics-usage-cost-2026-08-24`. They break down usage and cost by claude.ai project or by project tag, a label that an organization puts on a project. Only Claude Enterprise organizations can use them. For a Claude Console organization, the same API breaks down cost by workspace instead.